**Default states of the sharing toggles**

The Skill sharing toggle in a Claude organization is on by default for Team plans and for Enterprise plans that haven't set a skills preference. The Share with groups toggle is off by default, and an admin can enable it. Organizations with HIPAA readiness or other regulated configurations start differently: both skills and skill sharing are off by default there. An admin can enable them in the "Policy" tab of Organization settings > Plugins & skills.